Version 7.37095.0 is one of two thresholds to check before deploying the Claude Desktop `.pkg` over an earlier install on a Mac in a third-party (3P) deployment. The version served by the download link, `https://claude.ai/api/desktop/darwin/universal/pkg/latest/redirect`, must be 7.37095.0 or later, and it must also be at least as new as the app on the Mac. If either condition fails, wait until both hold.